User intent categories for ticket routing with Claude name the purpose of a support ticket. An example set has twelve: technical issue, account management, product information, user guidance, feedback, order-related, service request, security concerns, compliance and legal, emergency support, training and education, and integration and API. Each one divides into subcategories. Account management, for instance, contains password reset, account access issues, billing inquiries and subscription changes.